**Got a run ID like `drun_01abc124` from a log line. Which endpoint fetches just that one?**

Call `GET /v1/deployment_runs/{deployment_run_id}`. With your ID filled in, the request is:

```
GET /v1/deployment_runs/drun_01abc124
```

A deployment run is the record that a scheduled deployment in Claude Managed Agents (beta) generates for a trigger attempt. The path takes the run ID alone. On the retrieved run, `session_id` is set if a session was created, and `error` describes why creation was rejected if it wasn't.

The same lookup pairs well with webhooks: a `deployment_run` webhook event carries the run ID in `data.id`, so a handler can put that value straight into the path.